Two actions on Claude Platform on AWS start logging Anthropic staff access to a workspace's covered data: enabling the beta Enterprise Frontier Safeguards (EFS) and attaching a customer-managed key. Claude Platform and Claude Models on Google Cloud (Anthropic managed) have those two plus a third, disabling Anthropic Human Review. The feature they activate is Access Transparency, which is per workspace and permanent. Companies offering EFS to customers follow other rules, solely in the organization handling customer traffic.